**Total beginner with caching. I heard Claude can cache prompts automatically, without me marking anything. Can I use that mode on Amazon Bedrock?**

Not on the `bedrock-runtime` endpoint, which serves the InvokeModel and Converse APIs. Automatic prompt caching is the mode you turn on with a `cache_control` field at the top level of the request, and this endpoint doesn't support that field. Prompt caching itself is a supported feature there, so you still get caching. The way to get it is to set explicit cache breakpoints, meaning you mark the cache points in the prompt yourself. If you copy a sample request that uses the top-level `cache_control` field, replace that field with explicit breakpoints before sending it to Bedrock.